A boundary instruction in a Claude prompt for financial analysis tells Claude to stay inside the uploaded filings rather than estimate around them. One wording for it is: "Work only from the documents I've uploaded; where the filings don't support a number, say so instead of estimating." It is added on top of the prompt's other parts, which are the decision being made, the list of documents and the deliverables requested, such as a research memo and a model.